**I've been holding off on letting Claude fill in Ivo fields because I assumed it would overwrite answers we already have, or even change the contracts. Is that what happens?**

No, that isn't how the Ivo plugin for Claude behaves. Working through Ivo Assistant, the plugin can create AI-field definitions and extract field values that are missing, and it does so in the contract rooms you can access. Answers that already exist are skipped. Your contracts are neither edited nor deleted, and the same holds for field definitions that are already in place. What the plugin adds, then, is new field definitions and the values that were previously absent.